**Which Claude connector suits pathology research teams**

Digital pathology research groups, companion diagnostic development groups, drug development and biomarker discovery teams, novel drug discovery teams, and translational or immuno-oncology researchers all fall within the audience of one Claude integration. That audience, pharma researchers and healthcare providers working under a Research Use Only condition, is served by the Owkin connector, which lets Claude query H&E pathology slides through Owkin's Pathology Explorer agent.